A build engineer is wiring an automated job that fetches competitor ad data every night and feeds it to another script. Her worry is familiar: status messages mixed into the data would break the parser, and a silent failure would go unnoticed. The QuickDesign CLI (`@quickdesign/cli`) is designed for this, under what its README calls "Ship-ready" behavior. It writes JSON to stdout, sends diagnostics to stderr, and returns exit codes for pipelines.

Because of that split, her downstream script reads only JSON from standard output, while messages about problems land on standard error and the exit code tells the job how the command ended. When she checks results herself at the keyboard, she adds the optional `--human` flag for pretty-printed output:

```bash
quickdesign spy brands --search "Kizik" --human
```